**Why some cost has no claude.ai Project in a Claude API report**

A null Project ID does not always mean that the usage happened outside a Project, although that is one cause. Some products do not record a Project, most usage from before Project IDs were captured lacks one, and some usage had no Project assigned at the time it ran. The ID is also null on every row if the request did not group by it. The field is `claude_project_id`, limited to Claude Enterprise organizations, in Get Cost By Dimension (`GET /v1/organizations/analytics/cost`), a beta endpoint.